An automation engineer, Farid, has Claude Code working in his terminal against the company's AWS-billed workspace. Now he is writing a nightly program that runs Claude as an agent, and he expects to hunt for a separate AWS client or a special constructor option.

He needs neither. The Agent SDK reads the same environment variables as the Claude Code CLI, so any program that spawns the Claude Code subprocess can target Claude Platform on AWS, the Anthropic-operated Claude API with AWS authentication and billing. Before the call, the program needs `CLAUDE_CODE_USE_ANTHROPIC_AWS`, `ANTHROPIC_AWS_WORKSPACE_ID`, and one form of authentication: either a workspace API key in `ANTHROPIC_AWS_API_KEY` or AWS credentials.

With a key, Farid's launch script exports:

```bash
export CLAUDE_CODE_USE_ANTHROPIC_AWS=1
export ANTHROPIC_AWS_WORKSPACE_ID=wrkspc_01ABCDEFGHIJKLMN
export AWS_REGION=us-east-1
export ANTHROPIC_AWS_API_KEY=your-workspace-api-key
```

The workspace ID and key shown are placeholders for his own values.